Priya maintains a small open-source library on her own, and people keep asking where the docs are. All she has is a repository and no time to build a website that looks like it belongs to her project. She wonders whether anyone has built something that turns existing code into a finished site.

One such product is described in the Code with Claude session titled "Designing multi-agent systems: when to split, when to sandbox, what to ship". According to the session's description, the user has two ways to start: connect a GitHub repo, or paste a URL. The result is a fully branded documentation site, and Claude generates it.

For Priya, the first route fits, since her work already lives on GitHub. Someone whose starting point is a web address would paste that URL instead and get the same kind of output.